While testing a meeting-notes app, a developer approves the billing link in the browser, lands back in the app, and waits for a confirmation email that never arrives. The server-side step after the redirect hasn't been written yet.

In Linked billing, the beta Claude Platform OAuth feature that lets a customer's Claude organization pay for an app's Claude API requests, approval alone doesn't trigger the linking email. It depends on the code exchange, the step in which the app's back end exchanges the code after the customer approves. When the back end does so, Anthropic emails the customer's Admin and Billing members. If the customer approves and the back end never exchanges the code, nothing is sent. A customer who approves again while still linked gets no email either. A missing email proves little, because Anthropic doesn't guarantee sending or delivery.